An operations lead at a design agency wants a Monday report of the roles that were added or edited in the company's Claude organization during the past week. So far he has compared screenshots to spot differences.

List RBAC Roles (`GET /v1/organizations/rbac_roles`) gives him dates to work with. The endpoint is part of the beta organization API of the Claude API, lists role-based access control roles and is available to Claude Enterprise organizations only. Every role object carries two timestamps: `created_at` tells when the role was created, and `updated_at` tells when it was last updated. Both are strings in the RFC 3339 datetime format:

```json
"created_at": "2024-10-30T23:58:27.427722Z",
"updated_at": "2024-10-30T23:58:27.427722Z"
```

His report script parses both strings as datetimes and keeps the roles whose values fall within the last seven days.